Coding against Claude Platform from inside Claude Code needs no extra install to give Claude current reference material for the API, because a Skill with that material is bundled. The same Skill carries SDK documentation and best practices for eight programming languages. It is open source, and Anthropic also offers it for installation from the skills repository, https://github.com/anthropics/skills. This Agent Skill, a package of instructions and resources that Claude uses when relevant, is named the Claude API skill.